A small shoe brand owner sends three photos of a sneaker early in a chat, one from the side, one from the top and one of the insole, then spends several messages discussing the script. By the time she asks for the ad, those uploads are far up the conversation.

The QuickDesign skill, a plugin in the anthropics/claude-plugins-community repository, covers this in its multi-reference pattern guide. The guide closes with a checklist to run before generating, and its first item is: "What references did the user actually upload? (re-scan their messages)".

Claude is therefore meant to go back through her messages and find every photo before drafting the prompt for an image or video. The guide calls describing a photo in words instead of passing it a regression, because the result almost always contains invented details. Each photo found is attached with its own `--reference-image` flag.